**Normalisation in string-matching graders**

Normalisation is a fix for exact-match and substring graders that are too rigid when scoring outputs of a Claude application. Such graders compare text, so they can reject a correct answer over whitespace, casing, `4` versus `4.0`, markdown fences, units, thousands separators, or a sentence wrapped around the answer. Normalising both sides, the expected value as well as the output, removes these surface differences. The alternative is to accept a small set of equivalent forms.